A computer science student has registered her event handlers, yet her console stays silent. Authentication and meeting status seem to change, but none of her functions ever run.

The Zoom plugin's troubleshooting guide for the Zoom Meeting SDK on Windows covers this case, in which `SetEvent()` was called but the callbacks never execute. `SetEvent()` attaches an event listener, the object whose methods the SDK calls. The guide lists four things to check. The Windows message loop must be running. The listener pointer must be valid, meaning it was not deleted prematurely. The listener must be set before SDK methods are called. Finally, it should be allocated with `new`, because the SDK manages its lifecycle:

```cpp
AuthServiceEventListener* authListener = new AuthServiceEventListener(&OnAuthComplete);
authService->SetEvent(authListener);
```

For the message loop, the guide uses `PeekMessage()` with `PM_REMOVE`, followed by `TranslateMessage()` and `DispatchMessage()` for each message.